**Does the host allowlist block web search and connectors too?**

*I assumed that Allowed network hosts in Claude for Government filters all of Claude's traffic. Right?*

No, it covers tools only in specific places. **Allowed network hosts** lists the hostnames tools may reach, for example to install packages or fetch web pages. It applies to Claude Desktop and Claude Code, and its default is **None listed**.

The list governs web fetch and shell commands in Chat and Cowork, inline visualizations, and sandboxed shell commands in Code sessions on macOS and Linux. It also covers the Claude Code command-line tool's sandboxed shell commands while **Shell command sandbox** is **On**.

Web search, connectors, and the app's own connections don't use this list.